**Q: Some of my reports in Oneteam take several steps to assemble. If I hand that to Claude through the connector, is there anything that helps it get the summary right?**

The Oneteam connector includes a built-in reporting guide for this purpose, and its tool list contains `get_reporting_guide`. According to Oneteam, the guide "walks Claude through multi-step report flows so summaries stay accurate." The accuracy benefit is Oneteam's own claim in its Claude marketplace listing. The guide belongs to the connector's reports and analytics area, where Claude can also query engagement metrics, user counts over time, per-community statistics, performance reviews and survey results for an organisation you belong to.